**Which Claude Mythos model switch preserves reasoning**

Whether earlier reasoning survives a mid-conversation model change depends on direction. Going back to the older model, from `claude-mythos-5-2` to `claude-mythos-5-1`, the request completes successfully, but the Claude API discards the newer model's reasoning because Claude Mythos 5.1 is unable to read it. Upgrading the other way carries the reasoning along. That holds because Claude Mythos 5.2 can read the thinking blocks written by Claude Mythos 5.1.